**Memory Stores endpoints (Claude API beta)**

The Memory Stores endpoints in the Claude API beta manage memory stores, the objects under which individual memories are nested. There are six operations on the store itself. Two use the collection path `/v1/memory_stores`, and four target one store by its `{memory_store_id}`.

```
POST   /v1/memory_stores                             Create a Memory Store
GET    /v1/memory_stores                             List Memory Stores
GET    /v1/memory_stores/{memory_store_id}           Retrieve a Memory Store
POST   /v1/memory_stores/{memory_store_id}           Update a Memory Store
DELETE /v1/memory_stores/{memory_store_id}           Delete a Memory Store
POST   /v1/memory_stores/{memory_store_id}/archive   Archive a Memory Store
```